**Worked example: pointing a curious Claude user to privacy information**

A new Claude user asks a colleague, "I'd like to read about how Anthropic approaches privacy. Where should I look?"

*Step 1: identify the request.* The user is asking for information about Anthropic's privacy practices and wants to know where to find it.

*Step 2: name the destination.* The answer is Anthropic's Privacy Center, which Anthropic names as the place to visit for more information about its privacy practices.

*Step 3: add Anthropic's stated position.* In the Claude Help Center, Anthropic writes that it respects the privacy of everyone who engages with its products. The colleague can pass this along as Anthropic's own general statement.

A complete reply could read: "Go to Anthropic's Privacy Center. That is where Anthropic sends people who want more information on its privacy practices. The company also says in the Claude Help Center that it respects the privacy of all who engage with its products."

A less complete reply would repeat only the statement about respecting privacy. That sentence conveys Anthropic's position, but it leaves the user without a place to read further, so the reply also needs to name the Privacy Center.